**The `email_verified` claim**

`email_verified` in a Sign in with Claude (beta) ID token has two states: `true` or absent. It matters when the token's `sub` identifier is new and an existing account has the user's email address.

* **`true`:** Use that account. No login to it is required.
* **Absent:** Make the user log in to that account once to prove it's theirs. This holds even when the browser is already logged in to it. Should they log in to some other account, don't link it.